**When `sent_by_user_id` is null on agent-owned sessions and permission entries**

`sent_by_user_id`, the field in the Claude Compliance API's remote session messages response that names the human account behind a turn, can be null even on an agent-owned session. Several people may take part in such a session, and the value is null when the turn cannot be attributed to one human account, for example because no sender was recorded. On an entry for a permission request or answer, the field is set only where `decided_by`, which records who answered, is `user`.